A company with several Claude organizations may find that its approval for advanced security work landed on one that the security team doesn't use. One fix is to submit a new application, this time from the organization where the work will happen. The other is to contact the company's account team at Anthropic and request assistance. Both routes address an approval granted on the wrong organization in the Cyber Verification Program (CVP).